A plain string in `spinnerTipsOverride.tips` is the simplest custom spinner tip in Claude Code. It receives the default `cooldownSessions` and `priority`, both `0`, plus an id based on its position in the list. Because the id depends on position, reordering the list resets the tip's show history. An object with an explicit `id` keeps its history and cooldown across edits. Objects require v2.1.247 or later and are honored only from user, `--settings` and managed settings.

```json
{
  "spinnerTipsOverride": {
    "tips": [
      "Run /review before opening a PR",
      { "id": "gateway-errors", "text": "Check the gateway status page first" }
    ]
  }
}
```